**Q: If a background hook crashes in Claude Code, will I ever find out? And does Claude?**

You will. When an async hook (a command hook with `"async": true`) exits with a non-zero code, the terminal shows a notice and a line of its stderr on the next turn. The wording depends on the exit code:

- **Exit code 2 without `asyncRewake`**: the notice reads something like `Stop hook reported a problem`. On some events, such as `PreToolUse`, `PostToolUse`, and `Stop`, Claude Code also sends the stderr to Claude.
- **Any other non-zero code**: the notice reads something like `Stop hook failed`.

To have Claude see the error text on one of those events, write it to stderr and exit with code 2.